One audience wants a summary of how Claude Code affects development velocity. Another follows the productivity of individuals and teams from week to week. A third is comparing Claude Code with AI coding tools like Cursor and Copilot and needs exported numbers. Daily counts of sessions, lines added and removed, commits, and pull requests feed all of these reports, and an organization retrieves them through the Claude Code Analytics API.